**Our integration test for Managed Agents outputs is flaky: it passes when I step through in the debugger and finds zero files at full speed. Why?**

The likely cause is indexing lag. After a Claude Managed Agents session emits `session.status_idle`, its output files take about 1-3 seconds to appear in `files.list`, and pausing in a debugger hides that gap. Retry once or twice when the list is empty. In TypeScript:

```typescript
import { setTimeout as sleep } from "node:timers/promises";

const listFiles = () =>
  client.beta.files.list({
    scope_id: session.id,
    betas: ["managed-agents-2026-04-01"],
  });

let files = await listFiles();
for (let i = 0; i < 2 && !files.data.some((f) => f.downloadable); i++) {
  await sleep(2000);
  files = await listFiles();
}
```

This version tests `downloadable` because mounted input files are listed as well.